**In His Words: StudyFetch CEO Esan Durrani**

Esan Durrani is CEO and co-founder of StudyFetch, a learning platform built on Claude. These annotated quotations come from Anthropic's case study on the company.

**On college life.** "When you're in high school and middle school, your entire life is school," Durrani said. "In college, you start exploring internships and jobs—other things get introduced into your life." He pointed to 3:00 in the morning, when a professor will not respond, as the moment an AI tutor becomes critical.

**On what the product should be.** "We're not just building a generator that solves one problem in three seconds. We're creating a platform where students spend hours actually learning and understanding the material."

**On model quality.** StudyFetch's user satisfaction rose significantly after an upgrade to Claude 3 Haiku, and Claude 3.5 Sonnet brought even more dramatic improvements. Of testing Claude 3.5 Sonnet, Durrani said "it was immediately clear—this was the most accurate model we'd ever seen."

**On reaching other countries.** StudyFetch supports learning in over 20 languages, far beyond the US. Durrani described the expansion as organic: "When we saw thousands of requests for multiple language support, we knew we had to serve these students."

**On AI as a skill.** Durrani argued that today's students need to master AI in the way previous generations learned word processing. He compared it with teaching students Microsoft Word or Google Docs and said, "AI is that next essential skill."